While browsing his collector's data, a monitoring engineer finds a few lines quoted from a colleague's custom skill. He is puzzled, since the company left content capture switched off in Claude Desktop on third-party (3P).

Skill scanning explains it. When an organization turns on skill scanning, the telemetry export to its OpenTelemetry collector also carries records of the scan results:

- `custom3p_skill_scan_completed` records hold skill scan results.
- `custom3p_plugin_scan_completed` records cover uploaded plugins, in Claude Desktop 20.10192.0 or later.

The summary in such a record can quote the skill or plugin, and that holds even when `otlpContentCapture`, the content capture key, is off. The quoted lines are therefore no sign that the key was misconfigured. He can confirm their origin by looking at whether they sit in the summary of one of these two record types.